Users of a voice-memo app complain of a pause before every tidy-up begins. Reading through the request handler, the developer sees that it calls `agents.create()` first and `sessions.create()` second, for each memo.

The first call is the problem. In Claude Managed Agents, an agent is a persistent configuration that is meant to be reused. Calling `agents.create()` per request pays create latency on every invocation and leaves orphaned agent objects behind. The same goes for code that calls it at the top of every script run or on each cron tick.

The remedy is to hoist the call into one-time setup and persist the returned ID in config, an environment variable or a database. The Python handler then only starts a session through the SDK's beta namespace:

```python
session = client.beta.sessions.create(
    agent=AGENT_ID,
    environment_id=ENVIRONMENT_ID,
)
```

`ENVIRONMENT_ID` identifies the template for the session's container.